**Q: I work in operations and don't write code. My impression is that Paytm Payment Gateway for Claude is meant for people like me too, and not only for developers. Have I got that right?**

You have. The Paytm Payment Gateway listing on the Claude marketplace says it is "Built for merchants, developers, and operations teams," so operations staff are one of its three named audiences, alongside merchants and developers. The same listing describes Claude's role as a "payments co-pilot" and says Claude works directly with the user's Paytm merchant account. It presents tasks such as reviewing settlement status and reconciling payments as things done through conversation with Claude.